**We moved my project to a different workspace. Will simply rerunning `ant auth login` let me choose the new one?**

Not under the same profile as it stands. Anthropic's `ant` CLI stores each sign-in under a profile, and the profile keeps the Claude Console organization and workspace from its first sign-in for the later ones. You have two ways to get to the new workspace. One is to sign in under a new profile, whose first sign-in has you select a workspace in the browser:

```bash
ant auth login --profile newproject
```

That also makes `newproject` the active profile. The other is to change the existing profile's workspace and then sign in again. The same two options apply when you need a different organization.